**`partial_json` in code execution stream events**

`partial_json` is the field that carries a code execution sub-tool's input, as partial JSON, when a Claude API request sets `"stream": true`. It sits inside a delta of type `input_json_delta` in a `content_block_delta` event. Before those deltas, a `content_block_start` event opens a `server_tool_use` block naming the sub-tool, such as `bash_code_execution`. Events are sent as they occur.

```sse
event: content_block_start
data: {"type": "content_block_start", "index": 1, "content_block": {"type": "server_tool_use", "id": "srvtoolu_xyz789", "name": "bash_code_execution"}}

event: content_block_delta
data: {"type": "content_block_delta", "index": 1, "delta": {"type": "input_json_delta", "partial_json": "{\"command\": \"python analyze.py\"}"}}
```